# How to generate a daily report with the Claude Code GitHub Action

The Claude Code GitHub Action can run on a timer with no one mentioning `@claude`. It needs two things: a `schedule` trigger and a `prompt` input.

1. Create the workflow on the default branch, since GitHub runs scheduled workflows from that branch alone.
2. Set the cron expression. `"0 9 * * *"` means 09:00 UTC every day.
3. Use `claude_args`, the input that forwards CLI arguments, to pick the model with `--model` and permit tools with `--allowedTools`.

```yaml
name: Daily Report
on:
  schedule:
    - cron: "0 9 * * *"
jobs:
  report:
    runs-on: ubuntu-latest
    permissions:
      contents: read
      issues: read
      id-token: write
    steps:
      - uses: anthropics/claude-code-action@v1
        with:
          anthropic_api_key: ${{ secrets.ANTHROPIC_API_KEY }}
          prompt: "Generate a summary of yesterday's commits and open issues in ${{ github.repository }}"
          claude_args: |
            --model claude-opus-5-5
            --allowedTools "mcp__github__list_commits,mcp__github__list_issues"
```

No checkout step appears here. The two allowed GitHub MCP tools let Claude fetch commits and issues over the GitHub API, so a local copy of the code is unnecessary.

## Showing the report

To have the report displayed in the run's summary, add `display_report: "true"` under `with:`. Do this only when you trust every author of the commits and issues that Claude reads. The summary is readable by anyone who can view the run.

## If the reports stop

In a public repository, GitHub turns the schedule off once 60 days pass with no repository activity.